**Q: Solve Intelligence plugin for Claude: how many tools, and what names?**

Nine. The Claude marketplace listing for Solve Intelligence, a plugin for patent workflows in Claude, gives these tool names:

- `search_patents`
- `get_patent_content`
- `search_npl`
- `lookup_patent_search_entities`
- `list_patent_law_and_standards`
- `read_patent_law_and_standard`
- `search_patent_law_and_standards`
- `grep_patent_law_and_standards`
- `get_patent_search_guidance`

Three of the names begin with `search_` and two begin with `get_`, while the prefixes `lookup_`, `list_`, `read_` and `grep_` each appear once. The word `patent` or `patents` is part of every name except `search_npl`.